Minutes after creating a staff organization, an analyst at a company selling a Claude-based spreadsheet assistant wants to fire off a few test prompts. The Verification Portal had said during setup that it copies zero data retention (ZDR) to the new organization, so she assumes the setting already applies.

It may not be active yet. When a company creates an internal organization, the separate organization for staff use of Claude, to get the beta Enterprise Frontier Safeguards (EFS) feature, and the portal says it copies ZDR, the company should wait until Legacy ZDR is on there. Requests sent from that organization before then are retained.

The wait concerns only the new organization. The company's other organizations, including the one carrying customers' traffic, aren't affected. The analyst holds her tests until the Data retention page in the Claude Console shows **Legacy ZDR**.